A coding tutorial site gives each student an agent that runs commands in an isolated workspace. Worried about a slow first command, the developer plans to send a throwaway message such as "get ready" when the lesson page opens, just to warm things up.

Claude Managed Agents (beta) makes the throwaway message unnecessary. Every session, meaning an agent instance, references an environment, and that environment's sandbox starts provisioning as soon as the session is created. This happens before any event is sent, so the first tool call does not wait on it.

The developer can create the session on page load with the Python SDK:

```python
session = client.beta.sessions.create(
    agent=agent.id,
    environment_id=environment.id,
)
```

Because this call omits `initial_events`, the agent does no work yet. Work begins when the site sends the student's first question as a `user.message` event.